Token, call and time limits on Claude API tasks each come at a price. A signal, the kind of limit that the model can see, adds pressure to finish, and that pressure can cost quality. A stop, the kind enforced by the code or the API out of the model's sight, costs an answer each time it fires. Any such limit is therefore checked on the eval, the test that measures whether tasks are still answered well.